**Tax snapshot in the Claude for Financial Advisors prep doc: where's it from, and what's in it?**

The `/pre-meeting` template draws the tax snapshot from the estate platform and states the tax year that it covers. It sits in the Planning Opportunities section, below the plan snapshot. The fields are:

- filing status
- AGI (adjusted gross income)
- taxable income
- federal tax
- state tax
- capital gains
- dividends
- deductions
- brackets, both federal and state

For the brackets, the template says to give them as the platform returned them.